**PDF document block with citations enabled (Python)**

A Claude API document block carries a file into a message. For a PDF, its `source` has type `base64`, media type `application/pdf` and the file content in `data`. Adding `title` and `citations` enables citations, so Claude tracks where in the PDF it finds information.

```python
{
    "type": "document",
    "source": {
        "type": "base64",
        "media_type": "application/pdf",
        "data": file_bytes,
    },
    "title": "earth.pdf",
    "citations": { "enabled": True }
}
```

In this example the document is titled `earth.pdf`, and the variable `file_bytes` holds the PDF data.